# Decision guide: controlling MCP startup timing in the Claude Agent SDK

MCP (Model Context Protocol) servers begin connecting when a Claude Agent SDK session starts. Claude Code then sends the *init message*, a `system` message that reports each server's status as it stands at the moment of sending. Three controls adjust how long the session holds for servers.

| Goal | Control | Limit |
| :- | :- | :- |
| Lengthen, shorten or skip the first-turn wait | `CLAUDE_CODE_MCP_STARTUP_WAIT_MS` in the `env` option | The milliseconds you give |
| Hold startup for all servers | `MCP_CONNECTION_NONBLOCKING` set to `0` | 5 seconds by default |
| Hold startup for one server's tools | `alwaysLoad: true` on that server's config | The same cap |

**Choose the first control** when you want to pick the wait yourself, as in `CLAUDE_CODE_MCP_STARTUP_WAIT_MS: "5000"`. It covers still-connecting stdio, HTTP and SSE servers from any configuration location, `0` skips the wait, and it requires Claude Code v2.1.274 or later. Waits for a `permissionPromptToolName` server, an in-process SDK server and a named server (for example, one with a tool in `allowedTools`) apply regardless.

**Choose the second** when the whole connection batch should get a chance to finish before the init message goes out. `MCP_CONNECT_TIMEOUT_MS`, in milliseconds, moves the cap. Reaching the cap does not cancel anything, since pending servers continue connecting in the background.

**Choose the third** when one server's tools must be present at full schema on the first turn. Those tools are exempt from deferral by tool search, the feature for large tool sets. A remote server with a cached tool list is an exception to the waiting: it supplies its tools without connecting and without holding startup.